**Q: Our lab is tiny and short on computational people, so I'm wondering what a system like Biomni is supposed to change for groups like ours.**

Anthropic's case study on Biomni, the Claude-powered biomedical agent from Stanford researchers, credits it with a 100x speedup in bioinformatics analysis and says this changes what is economically feasible. Hypotheses that would have taken months of setup can be tested in hours, according to the case study. It also says a single scientist can pursue multiple research threads that previously required entire teams. For resource-limited labs, the claim is that Biomni opens access to cutting-edge analytical capabilities, so that researchers compete on ideas rather than computational resources or team size. These are the case study's own characterizations of Biomni's impact.